A boat-rental company's booking assistant receives messages around the clock, and the vendor behind it must decide what happens to that live traffic during a switch of terms. The customer was marked under only the zero data retention (ZDR) terms, and the Anthropic account team has now confirmed that it can be marked for Enterprise Frontier Safeguards (EFS).

The traffic is dealt with first, while the old mark still exists. The order is:

1. Move the customer's ZDR requests to 30-day retention, or pause them.
2. Remove the mark.
3. Mark the customer again.
4. Check the customer's status.

These steps end the rental company's ZDR. A fresh mark also doesn't clear the traffic for its new home: the vendor moves the requests to a workspace with EFS on only after Anthropic approves the user profile.